**`Request is prohibited by organization's policy` in Claude Tag**

`Request is prohibited by organization's policy` is the error text Google returns with a 403 when a VPC Service Controls perimeter blocks a call. If Claude reports it for a Google Cloud identity connected through Claude Tag's federated agent access, the token exchange already worked and the perimeter is what refused the request. Resolve it by adding an ingress rule for the API that Claude called.